**I've shipped plenty of Android builds, but Zoom's React Native Meeting SDK is new to me. I recall its sample targeting Java and Kotlin 17. Is that right?**

Yes. The Android setup notes in the React Native Meeting SDK skill of the partner-built Zoom plugin, kept in the anthropics/knowledge-work-plugins repository on GitHub, record "Java/Kotlin target 17 in sample." They list it among the observed setup details, so it describes how the SDK sample is configured.

The same notes advise always verifying such details against your app's own React Native/Gradle/Kotlin compatibility matrix. Before copying target 17 from the sample into your project, confirm that it fits the versions of React Native, Gradle and Kotlin your app already uses.